A nurse named Priya has typed things to Claude after night shifts that she hasn't told anyone. When a banner offering a helpline and a safety plan appears, she holds back, picturing a stranger who has already read the whole chat.

Anthropic does not send Claude conversations to crisis helplines or to the safety plan, the digital tool from the nonprofit Koko. Priya's interactions with Claude remain with Anthropic. Helpline personnel and the safety plan have no access to her messages, her account information, or anything else related to her use of Claude.

Since a responder has no information about what she discussed with Claude, Priya decides what to tell them and how much.